"Who approved this?" asks the head of operations at a craft brewery's wholesale ordering service. Her alert claims that a risk was just accepted, but no employee made any decision that day. The home-made rule checks only the record's status.

In Security posture on Claude Platform, an automatic change keeps the attestation's `status`. An attestation that ended automatically (`lapsed`) can therefore still show `accepted_risk` in its Compliance API Activity Feed activity, although nobody accepted anything. Anthropic's sample rule for a SIEM (security information and event management system) leaves out the `system_actor` to avoid this false alarm:

```sql
type == "org_security_control_attestation_updated"
AND status == "accepted_risk"
AND actor.type != "system_actor"
```

The sample rule for controls attested as Failed, which matches `status == "control_failed"`, carries the same `actor.type != "system_actor"` condition for the same reason. A separate rule on `action == "lapsed"` catches the automatic endings.